**Q: A teammate told me that the `--web` flag for adding MCP servers in Claude Code is only for Team and Enterprise customers. I'm on Pro, so am I out of luck?**

A: Your teammate is mistaken about the plans. As announced on Dec 3, 2026, the `--web` option of `claude mcp add` is available on Pro, Max, Ultra, Team, and Enterprise plans. Two conditions apply: you need to be signed in with claude.ai, and the option is available in eligible setups, so being on a listed plan is not the only requirement. The option adds a remote MCP server, given by a name and its https:// address, to your claude.ai account as a connector that works in both claude.ai and Claude Code.